# Decision Guide: Integration Surface and Identity Handling for Zoom Contact Center

The Zoom plugin, a partner-built Claude plugin in Anthropic's knowledge-work-plugins repository, describes one stable architecture pattern for Zoom Contact Center in a document under `skills/contact-center`. The pattern is meant to hold for app, web, and mobile integrations alike, and it has four layers: Integration Surface, Engagement State Layer, Channel Service Layer, and Persistence Layer. The questions below start at the first layer and move to the plugin's guidance on security and identity.

**Where will the integration run?**

| Location | Integration Surface option |
|---|---|
| Inside the Zoom client | Zoom Contact Center App, an embedded webview |
| On an external site | Web SDK/Campaign SDK |
| On a mobile device | Android/iOS native SDK |

**Is it a Contact Center app scenario?** If so, the plugin advises using explicit paths for refreshing user and session identity. It names two of them, `authorize` and `getAppContext`.

**Does it include a PWA (progressive web app) flow?** In that case the integration should not depend on the `x-zoom-app-context` header. The plugin states this warning for PWA flows specifically.

**Where should OAuth and app context decryption happen?** The plugin recommends keeping both on the backend. Its wording carries the qualifier "where possible," so the backend is the preferred place for this work without being stated as an absolute requirement.

Because the pattern is designed to work across all three kinds of integration, the choice made in the first question settles the Integration Surface layer, while the engagement state, channel service, and persistence layers remain part of the design in each case.